Every Sunday night, a sales director at a packaging firm combs through her team's deals to prepare for the week, and she wants that chore to happen without her. Anthropic's July 2026 guidance for Claude Fable 5 in Claude Cowork calls the fix delegating the timing. For work she wants repeated, she describes the outcome, and Claude sets up the schedule and turns it into a recurring task. Anthropic's example wording is "I want to start every Monday knowing what changed in the pipeline and what needs a decision."

Claude can also save the procedure as a skill, which teaches it a process her team uses, and put that skill on a schedule. It works through the tools she has already connected. Scheduled tasks count toward her usage limit, so she should turn off any she stops needing.